**Q: My Zoom bot runs on a backend with nobody logged in, so I should create a Server-to-Server OAuth app for it, right?**

No. According to the team-chat API Selection Guide in the partner-built Zoom plugin, Zoom chatbots require a General App (OAuth), not Server-to-Server OAuth. The reason it gives is that Server-to-Server (S2S) apps don't support the Chatbot feature. The guide lists "I need to use Server-to-Server OAuth for bots" among its common misconceptions. Choosing a General App doesn't force a login step on your bot: the Zoom Chatbot API, which sends messages as the bot through `POST https://api.zoom.us/v2/im/chat/messages`, authenticates with the client_credentials flow and needs no user login.